**How to time one Claude API request without starting your application**

Sometimes the thing to measure is a single kind of request: one prompt layout sent with one set of parameters. The claude-api skill includes a script for this case, `shared/latency-optimization/latency_probe.py`. It times one request shape on its own, so the application that normally sends the request does not have to run. The script belongs to the skill's latency workflow, started with `/claude-api latency-optimize`.

1. **Confirm that something will be timed.** The workflow has four supporting files under `shared/latency-optimization/`: the references `levers.md`, `measuring.md` and `search.md`, and the script `latency_probe.py`. Each is meant to be read when the need arises and no earlier.
2. **Open `measuring.md`.** It covers what to log, percentiles, how to compare two versions, and the probe. Instructions for running the script are under the heading "The probe - timing one request shape".
3. **Get approval for any spending.** Nothing billed runs without the user's yes. A budget that the user has named covers every run inside it and nothing beyond it.
4. **Time both versions together.** Measure the current setup beside the change, on the same tasks and from the same client. A number from an earlier run is not a valid baseline, because latency varies with traffic load and time of day.
5. **Label the result honestly.** A difference inside the noise is reported as "can't tell". When the project has no eval, meaning no test of answer quality, the timings are labeled "quality not checked" and the change remains a proposal.

A probe result describes one request shape. For an agent, the wait that matters is the whole task, which includes every call in the loop and everything that happens between calls.